**Where the Okta token goes in each SDK language**

Once a workload holds a token from Okta, it must hand that token to the Anthropic SDK so Workload Identity Federation can exchange it for access to the Claude API. The place to hand it over depends on the language. Go code uses `option.WithFederationTokenProvider()`, Java code uses `IdentityTokenConfig`, and Rust code calls `.identity_token()`. In PHP the name is `identityProvider`, without the word "token". Three languages differ only in casing style: `identityTokenProvider` for TypeScript, `IdentityTokenProvider` for C#, and `identity_token_provider` for Python.